The `groups` subcommand of `sra_geo_fetch.py`, from the nextflow-development skill in Anthropic's bio-research plugin, displays a GEO study's sample groups organized by data type and layout.

```bash
python scripts/sra_geo_fetch.py groups <GEO_ID>
```

Each group is shown with its count, GSM range and estimated size, which is useful for studies with mixed data types. The output also lists the group names that the `--subset` option accepts. A name joins data type and layout, as in "RNA-Seq:PAIRED" or "RNA-Seq:SINGLE".